**Q: I already built a chronology for a matter last month with the litigation-legal plugin. What happens when I run /chronology on it again?**

The /chronology skill in the litigation-legal plugin, part of Anthropic's GitHub repository anthropics/claude-for-legal, calls for an incremental build whenever the matter's `chronology.md` already exists. It tells Claude to read the prior version first, then build a new chronology from the current sources and diff the two. The prior version number is preserved, and the new file is written as `v[N+1]`, where N is the number of the version it follows. Claude is then to output a summary of what changed, so counsel can see the differences between the two builds.